Daily active users and sessions, suggestion accept rate, accepted lines of code, PRs shipped with Claude Code's help, a ranking of top contributors, and a CSV file of contribution data for custom reports all come from one place on Claude for Teams and Claude for Enterprise plans: the Claude Code analytics dashboard at claude.ai/analytics/claude-code. The figures about shipped PRs and lines are contribution metrics, a public beta that requires the GitHub integration, covers github.com repositories, and is unavailable with Zero Data Retention or customer-managed encryption keys.